**Q: Which credential type do I pick in Claude Tag so Claude can read from S3 and DynamoDB? And will the model see my keys?**

Pick **AWS SigV4** when you fill out the custom connector form in Claude Tag. That type is meant for AWS service APIs, with S3, Lambda, and DynamoDB as typical cases. The model won't hold your keys, and neither will the sandbox where Claude works. Signing is done by Agent Proxy, the component that attaches credentials to outbound requests at the boundary. It works out which AWS service and which signing region apply by reading the request's hostname, then signs each request with the credential you stored.